**Subagent forking: default state in Claude Code**

Subagent forking is the Claude Code feature that lets a subagent inherit the full conversation and its prompt cache instead of beginning with a blank context. Forking is on by default. It applies to subagents started with the following value:

```
subagent_type: "fork"
```

Such a subagent already knows the earlier discussion when it starts.